The Oneteam connector lets Claude examine the academy courses, or training courses, on a user's Oneteam Employee Experience Platform. Claude can list courses, inspect them and read learner feedback. Completion can be tracked in four states: starting, progressing, finished and overdue. That tracking works organisation-wide or per course and reaches down to individual users. The connector's tools include `list_academy_courses`, `get_academy_course`, `get_course_feedback` and `get_academy_progress`.